**Checking Claude's reach before sensitive work**

A member about to run finance, legal or people-related work in a private channel may first want to know what Claude can get to from there. Asking Claude directly, in that same channel, is the way to check. The task can follow afterward, and it is done when the reply is visible only in the channel and uses only what the channel holds. The Claude Tag prompt for the check is:

```
@Claude what can you access from this channel?
```